**Comparison: two pairs of similar components in the Oak National Academy plugin for Claude**

Four components of the Oak National Academy plugin for Claude fall into two pairs with closely matching descriptions in the plugin's listing. One pair examines the order of a curriculum, and the other reports what pupils misunderstand.

*The sequencing pair*

| | `audit-sequence` | `sequencing-auditor` |
|---|---|---|
| What it examines | A draft plan | A draft curriculum sequence |
| First reference point | Oak's thread-graph of coherently sequenced units | The same thread-graph |
| Second reference point | The prior knowledge statements that each unit records | The same statements |

Both measure a draft against two things from Oak: the thread-graph, which holds coherently sequenced units, and the statements of prior knowledge recorded by each of those units. A request to audit, sanity-check or sequence-check a plan is the kind that `audit-sequence` is meant for.

*The misconception pair*

| | `find-misconceptions` | `misconception-miner` |
|---|---|---|
| What it surfaces | Pupil misconceptions that Oak has documented for a topic | Known pupil misconceptions for a topic, from Oak's misconception graph |
| First pairing | Where the misconception surfaces in the teaching sequence | How the error shows up |
| Second pairing | A concrete teacher response | A concrete teacher response |

The described difference within this pair lies in the first pairing. `find-misconceptions` locates each misconception in the teaching sequence, whereas `misconception-miner` says how the error appears. Each supplies a concrete response for the teacher. A question such as what pupils get wrong is what `find-misconceptions` is intended to handle.